The build image for a comic translation service is tiny, with a shell and curl but no language runtime. Its maintainer wants a step that lists the workspaces in the company's Anthropic organization, and her draft sends only the key.

A credential alone is not enough. Every curl request to the Admin API also needs an `anthropic-version` header, for example `2026-10-21`:

```bash
curl https://api.anthropic.com/v1/organizations/workspaces \
  -H "x-api-key: $ANTHROPIC_API_KEY" \
  -H "anthropic-version: 2026-10-21"
```

Here the variable holds an Admin API key (`sk-ant-admin...`), since a workspace-scoped key doesn't work on this endpoint. An `org:admin` OAuth token goes in `authorization: Bearer` instead, with the same version header beside it. The chosen version shapes some responses: on `2026-10-21`, API key responses carry `scope` in place of `workspace_id`, and no error mentions the missing old field.